**We're writing a Ruby app where the Anthropic SDK calls MCP tools. Does the trace follow the call into the MCP server automatically?**

Not in Ruby. During an MCP tool call, the Anthropic SDK's tool span is the current OpenTelemetry span. For server spans to nest under it, two parties must cooperate: the MCP client library puts the trace context into `_meta`, and the MCP server reads it from there.

On the client side, the Python `mcp` package does this from version 2.0 onward, and so does the C# `ModelContextProtocol` package. The MCP SDKs for Ruby, TypeScript, Go, Java, and PHP don't do it on their own. Even with a Python or C# client, a server that ignores the trace context in `_meta` adds nothing under the tool span.